**In the Asana setup command for Claude Code, `--client-secret` has nothing after it. I take it that's deliberate, so that the secret gets typed in separately and isn't written to a file?**

That's correct. According to the Asana plugin's README, passing `--client-secret` with no value makes Claude Code prompt for the secret and store it securely in your OS keychain, never on disk. The flag appears like this in the command that adds Asana's V2 MCP server:

```bash
claude mcp add --transport http \
  --client-id YOUR_CLIENT_ID --client-secret \
  --callback-port 8080 \
  asana https://mcp.asana.com/v2/mcp
```

Since the prompt is hidden, run the command in a terminal and not inside a Claude prompt. `YOUR_CLIENT_ID` stands for your Asana app's Client ID.